A multimodel configuration on the Claude Platform, such as an advisor or orchestrator pairing, has to beat the single model's whole curve of score against spend before it is worth adopting. That curve plots results across effort levels, so the default setting is just one point on it. Each score comes from an outcome check written for the task, for instance that tests pass, a ticket is closed, or a row count is correct. Cost per task is recorded beside the score.